**Getting repo files into a Cowork project on the organization's server**

*Some of my GitHub files stayed on my computer instead of going to our server. What now? And can I just re-add the repos that did make it over?*

Where an organization deploys Claude Desktop with its own model provider and uses the GitHub connector, check whether its server offers the repository under **GitHub** in projects. If it does, add the repository there. If not, upload the files you need.

Take care with repositories whose copies already went to the server. Those arrived as ordinary files, and **Sync now**, the control that fetches the newest repository version, doesn't update them. If you add such a repository on the server, delete those earlier copies from the project.